**Set Up Slack Channel takes Slack's IDs**

Set Up Slack Channel is the Claude Tag API request that gives a Slack channel a Claude Tag settings record from code. It requires two values, both assigned by Slack: the workspace ID and the channel ID. A channel can also be set up by a person in claude.ai, or by Claude's first use in it, which usually happens when someone adds Claude to the channel in Slack. The API is a beta for Claude Enterprise organizations.